An orchestra-services firm drafts concert program notes with Claude, and its whole stack runs on AWS. A developer has found a checklist for covering an application with one identity and is ready to create it this afternoon.

He should hold off. That checklist describes the Enterprise Frontier Safeguards (EFS) path in which one user profile serves the whole application, and the path is meant for Claude Platform. The firm uses Claude Platform on AWS, and despite the similar name, it counts as a cloud platform for EFS purposes.

On any cloud platform, the first move is a conversation with the account team, before a single user profile is created. The developer writes to the firm's account team, says that it runs on Claude Platform on AWS and wants EFS, and leaves profile creation until he has their answer.